**Troubleshooting: users lose access after the Claude Enterprise seat migration**

This entry applies to Claude Enterprise organizations whose Standard and Premium seats have been converted to the Claude Enterprise usage-based seat.

**Symptom: users are blocked right after migration.**
Look at the org-level spend limit settings first. If an admin once set a $0 limit on usage credits, that $0 persists through the migration and can block all access immediately.

**Symptom: one person is blocked while colleagues keep working.**
Check that person's individual spend limit in Organization settings → Usage. Per-user limits survive the migration, but they measure something different afterward. On Standard and Premium seats the limit counted only usage credits, which the settings call "extra usage". On usage-based seats it counts everything the user consumes. A $0 limit blocks the user right after migration, and a very low one such as $1 can block them soon after.

**Symptom: one person in a SCIM-provisioned organization has lost access, and the spend limit looks fine.**
Once SCIM is enabled, the identity provider (IdP) is the source of truth for user accounts. Confirm that the person is listed in the IdP, and check whether their email has changed there. Claude accounts are associated with user emails, so a changed address could cost the user their access.

**Symptom: all members of one SCIM group are locked out of the organization.**
Find out whether the group was renamed in the IdP. When its name no longer matches what is configured in Claude.ai, members lose access until the group mappings are updated. Re-sync the group at Organization settings → Organization and access → User provisioning → SCIM directory sync → Sync.